**Opting a Zoom Contact Center user in or out of queues, and managing the user's recordings**

Opting a user in to or out of queues as a batch is done in Zoom Contact Center with this request, named `BatchOptInOrOutUserQueues`:

```
PATCH /contact_center/users/{userId}/opt_in_out_queues
```

The user's queues can be listed with GET `/contact_center/users/{userId}/queues`, which is `listUserQueues`. For recordings, the address is `/contact_center/users/{userId}/recordings`. Viewing the user's recordings is a GET called `listUserRecordings`, and deleting them is a DELETE called `deleteUserRecordings`.